A paid Claude plan, of any kind, is the plan requirement that Anthropic states for using Claude inside Microsoft's spreadsheet, presentation, word processing, and email apps. Mac users and Windows users both qualify. These terms apply equally to four add-ins: Claude for Excel, Claude for PowerPoint, Claude for Word, and Claude for Outlook.